`always_ask` and `auto` are the two settings under which a tool call can pause for approval during a scheduled run in Claude Managed Agents (beta header `managed-agents-2026-04-01`). Calls under `always_ask` pause for approval, and MCP tools use that setting by default. Calls under `auto` pause when no determination is reached. A scheduled run is a session created by a deployment's cron schedule with no client attached, so a paused call holds the run indefinitely until something, such as a `session.status_idled` webhook handler, answers it.